**Q: DNS for our MCP server checks out with public addresses only, but the Claude connector still fails with "Couldn't reach the MCP server" and the app logs are silent. We sit behind a CDN. Where do I look next?**

Look at the edge. Even with correct DNS, a layer in front of your MCP server can stop Claude's request before the application receives it. The candidates are a CDN, a web application firewall (WAF), a bot-management rule, or a rate limiter. Open your edge or CDN logs and search for `403` or `429` responses that your application didn't generate, paying closest attention to the time of a Connect attempt in Claude. If you find them, allowlist Anthropic's published outbound IP range or exempt your MCP and OAuth paths from the rule.